Eight months ago, a developer at an aquarium-supply shop built a container image for a stock-forecasting agent and pasted its secret into a config file. Neither has been touched since, because everyone assumed that Anthropic looked after them.

The shop runs a self-hosted sandbox for Claude Managed Agents (beta) on the Claude API, so both items belong to the shop. Whoever runs the worker, the program that performs the agent's bash and file tool calls, is the operator of its hosts. The operator hardens the sandbox image. The operator also stores and rotates the environment key, which is generated in the Claude Console and which the worker authenticates with.

On Claude Platform on AWS and Claude Models on Google Cloud (Anthropic managed), the worker uses the platform's credentials instead of an environment key. With a cloud environment, Anthropic runs the sandbox and you operate nothing.